**`aws` commands work on my machine, yet `$AWS_ACCESS_KEY_ID` is empty, and my cURL request to Claude on Amazon Bedrock needs it. Must I paste keys in by hand?**

No pasting is needed. cURL signs the Bedrock request with AWS credentials held in environment variables, and the AWS CLI can fill those from its own configuration. Run this in the same shell first:

```bash
eval "$(aws configure export-credentials --format env)"
```

After that, the cURL signing options pick up the values: `-u "$AWS_ACCESS_KEY_ID:$AWS_SECRET_ACCESS_KEY"` for the key pair and `-H "x-amz-security-token: $AWS_SESSION_TOKEN"` for the token, used together with `--aws-sigv4 "aws:amz:us-west-2:bedrock"` for the `bedrock-runtime` endpoint in `us-west-2`. If the model ID in your URL contains a colon, you need cURL 8.9.0 or later.